During a test, a retail chain's systems administrator asks Claude to open a restricted pricing sheet, and Claude reads it out. She set up the restriction that morning and expected a notice instead.

For sensitivity label blocking, the Claude Enterprise beta that blocks content by Microsoft Purview label, she works through three checks:

- **The list:** the exact label or sublabel must be on it. Blocking a parent label doesn't block its sublabels.
- **Timing:** wait a few minutes after applying a label, or 30 minutes after changing the list.
- **SharePoint and Purview settings:** files need co-authoring for files with sensitivity labels and PDF support, plus video support for labeled videos. For email, each label's scope must include emails. Multi-Geo tenants run `Set-SPOTenant -EnableAIPIntegration $true` in each geo location.

The Microsoft 365 connector can't block a label that Microsoft doesn't report.